Greta manages the office of a family plumbing firm and has heard the plugin offers twelve ready-made routines, yet she counts only eleven folders. Both numbers are right for Anthropic's Small Business plugin.

The eleven command folders, each a command that chains skills together, are `/report-pack`, `/pay-the-bills`, `/restock`, `/grow-pipeline`, `/marketing-monday`, `/reactivate`, `/plan-payroll`, `/close-month`, `/tax-prep`, `/monday-brief` and `/call-list`.

The twelfth flow is the scheduled inquiry chain. It has no folder of its own because it lives inside the `speed-to-lead` skill, which is why Greta could not find it. Its gate, the set of connectors needed before it runs connected, matches that skill's: HubSpot plus Gmail.